**Where's the force-logout for a member in Claude Team? And can I use it on an Owner?**

The feature is called "Sign out everywhere," and it is in beta on Claude Team and Enterprise plans. To end a member's sign-in sessions:

1. Go to Organization settings > Members.
2. Click the three-dot "..." menu to the right of the member.
3. Select "Sign out everywhere."

Whether it works on an Owner depends on your role. Only Owners can sign out other Owners, so an Admin can't. Two targets are off limits: you can't use it on yourself, and nobody can use it on the Primary Owner. The member you sign out can sign back in immediately afterward unless you also remove them from the organization or your identity provider.